A freelancer's invoicing app lost a carefully tuned template when Claude, asked for a new layout, wrote to a filename that was already taken. The app also failed whenever Claude tried to open the templates folder rather than a file.

Two commands of the Claude API's text editor tool (`text_editor_20250728`) are involved, and the app's handler executes both.

`view` takes `path` and an optional `view_range`. It returns file contents or a directory listing, so a folder is a valid target.

`create` takes `path` and `file_text`. It creates the file or overwrites it with `file_text`, and the handler should create a backup if the file already exists.

```json
{"command": "create", "path": "templates/invoice.html", "file_text": "<h1>Invoice</h1>"}
```

With a backup made before that write, the old template is recoverable. For both commands, resolve `path` and confirm it stays within the project root first.